Three outside services need to feed a logistics company's dashboard, and each has a different way of letting programs sign in. Jonas, the engineer on the project, wants to plan the sign-in for each one, grant no more access than the job needs, and keep the actual passwords and keys out of the planning conversation.

The `api-auth-method-mapping` skill fits this problem. It belongs to API Connections - Automations.app, a Claude marketplace plugin made by Automations.app. According to the listing, the skill designs least-privilege authentication for an API connector, meaning a sign-in setup limited to the access the connector requires. It covers API keys, bearer tokens, OAuth and vendor-specific methods, and it does so "without sharing real secrets." That last condition matches Jonas's wish to keep real keys out of the work. To get the skill, he selects "Add to Claude" on the plugin's listing.